A clinician-scientist new to single-cell RNA-seq downloads a public dataset and plots how each quality measure is spread across cells. One chart has two humps, another trails far to the right, and a third ends abruptly like a cliff.

The scverse QC guidelines in the single-cell-rna-qc skill of Anthropic's bio-research plugin explain each shape in a histogram. A bimodal distribution may indicate mixed cell types or quality issues. A long tail is common for count depth (total UMI/reads per cell), and filtering by MAD, the Median Absolute Deviation, handles it. A sharp cutoff may indicate prior filtering or technical artifacts. Violin plots show distribution shape and density: the median, drawn as a line, and the mean, drawn as a diamond, should be similar when the distribution is symmetric, and a wide distribution suggests high heterogeneity.